**Which switches leave only the company's status line?**

Tomás runs developer tooling at a logistics firm. He wants to know when engineers will get the company's status bar and file picker in Claude Code in place of their personal ones.

The keys are `statusLine` (a custom status line) and `fileSuggestion` (a custom command behind `@` autocomplete). Claude Code narrows them, reading them only from the organization's managed settings, in three situations:

- `allowManagedHooksOnly` is set.
- `disableAllHooks` is `true` outside managed settings once settings precedence has been applied.
- Claude Code was started with `--safe-mode`.

For Tomás, the first fits. It goes in managed settings and also restricts which hooks run:

```json
{
  "allowManagedHooksOnly": true
}
```

An earlier check can override all this: if managed settings set `disableAllHooks`, or the folder isn't trusted, both features are off entirely.